**Where a Claude Code mod attaches its event handlers**

To make code run when something happens in Claude Code, such as a session starting or Claude reaching for a tool, a mod (a plugin with a JavaScript or TypeScript entry file) needs one handler per event. These handlers are called hooks. They are set up at load time by passing an event name and a function to `on`, inside the exported `register(on)` function of the hooks module, for example `hooks/register.js`. Mods need Claude Code v2.1.287 or later.

```javascript
export function register(on) {
  on('session.start', async ($, e, next) => {
    return next(e)
  })
  on('tool.call', async ($, e, next) => {
    return next(e)
  })
}
```